A drop of 7 points for roughly unchanged cost shows that giving a Claude model a stronger adviser can hurt. The gap was larger than run-to-run noise: Claude Opus 5.5 at `low` effort reached 61.7 with Claude Fable 5.1 available to consult, below what it scored by itself. It asked for advice once across 300 tasks. Anthropic recorded this advisor-strategy result on the Chartography benchmark.